Hikers use a mushroom-foraging chat, built in Python on Claude Fable 5.2 (`claude-fable-5-2`), to ask about toxic look-alikes. One evening a question is turned down and the conversation goes no further. The developer had assumed that another Claude model would step in unprompted.

The Claude API doesn't do that unless asked. Refusal fallbacks are opt-in, so a request declined on policy grounds simply stops, with `stop_reason` set to `"refusal"`. Opting in means sending the server-side `fallbacks` parameter, a beta feature, through `client.beta.messages.create(...)`:

```python
betas=["server-side-fallback-2026-07-01"],
fallbacks=[{"model": "claude-opus-4-8"}],
```

The fallback model can refuse too, so the app still needs a path for `"refusal"`. The Batches API rejects `fallbacks`. It is unavailable on Amazon Bedrock, Vertex AI and Microsoft Foundry and isn't listed for Claude Platform on AWS. On those four platforms, register the client-side `BetaRefusalFallbackMiddleware` on the client.